**A Slack workspace paired to the wrong Claude organization**

Companies with several Claude organizations, such as a trial one next to the main one, can end up with Slack paired to the wrong one. Moving the workspace requires an Owner in that wrong organization to revoke the pairing, which irreversibly deletes the workspace's Claude data. Where the pairing is correct and the **Enable Claude Tag in Slack** switch is already on, the account team has to confirm that the organization is enabled for Claude Tag. These are the two follow-ups for a persistent "Claude Tag has been turned off for your Claude organization" reply.